From a laptop on the factory VPN, the key-publishing address for a parts-inspection report writer loads fine. From a home connection without credentials, the same request fails, and the developer wonders whether Claude API sign-in can still work.

The service's identity comes from Idira Secure Workload Access (SWA) as a JWT-SVID, a short-lived token that Workload Identity Federation exchanges for an Anthropic access token. Anthropic needs the trust domain's public keys, and a federation issuer's `discovery` mode needs a public issuer.

The test is to request the OpenID Connect (OIDC) discovery document, at the trust domain's `oidc_discovery_url`, from outside your network and with no credentials. If Anthropic can't reach the issuer, `discovery` mode doesn't fit, and the public keys have to be given to Anthropic through another JWKS source mode, meaning another way of supplying those keys.